Meeting prep, follow-up drafts and pipeline review are three advisor tasks that can draw on a firm's portfolio data and CRM records through one partner's plugin for Claude for Financial Advisors, Anthropic's suite of connectors and skills for advisors. The partner stated that the data is used inside the permissions and controls a firm already has, and that advisors walk in prepared without spending hours pulling everything together. The description comes from Orion, quoted in Anthropic's announcement.